`~/.claude/plugins/mcpb/` holds files that Claude Code extracts from a plugin's MCP bundles. When an uninstall deletes the plugin's options and secrets, Claude Code also deletes the files that v2.1.326 or later extracted there from that plugin's bundles. It keeps them while another plugin uses an identical bundle. Any extracted files still in the directory are cleaned up automatically once no session has used them for the `cleanupPeriodDays` period.